# How to run the Zoom Team Chat chatbot example locally and pass URL validation

These steps apply to the chatbot setup example in the Zoom plugin's team-chat skill (`partner-built/zoom-plugin` in the GitHub repository anthropics/knowledge-work-plugins).

**1. Write the server.** `server.js` loads environment variables with dotenv, adds JSON and URL-encoded body parsing to an Express app, and exposes two routes. The port is `PORT` from the environment, or 4000 if that is unset.

```javascript
require('dotenv').config();
const express = require('express');
const { handleWebhook } = require('./routes/webhook');

const app = express();
const PORT = process.env.PORT || 4000;

app.use(express.json());
app.use(express.urlencoded({ extended: true }));

app.get('/', (req, res) => {
  res.json({ message: 'Zoom Team Chat Bot is running!' });
});

app.post('/webhook', handleWebhook);
```

**2. Expose it.** ngrok gives the local server an HTTPS URL. Install it, start the bot, run the tunnel in a new terminal, and copy the HTTPS URL that results.

```bash
npm install -g ngrok
node server.js
ngrok http 4000
```

**3. Save the endpoint.** In Zoom Marketplace, set the Bot Endpoint URL to that address followed by `/webhook`. Zoom then sends an `endpoint.url_validation` request.

**4. Know what answers it.** `handleWebhook` in `routes/webhook.js` begins with `verifyZoomWebhookSignature(req)`, then runs `const { event, payload } = req.body` and dispatches through `switch (event)`. For the validation event it takes `plainToken` from `req.body.payload` and derives `encryptedToken` with `crypto.createHmac('sha256', process.env.ZOOM_VERIFICATION_TOKEN).update(plainToken).digest('hex')`. The reply is HTTP 200 with JSON `{ plainToken, encryptedToken }`, and Zoom Marketplace shows a green checkmark when validation succeeds.